A browser task that was running without prompts may start asking permission at every step. In Claude in Chrome this happens when Claude repeatedly hits blocks from its safety review, at which point it returns to step-by-step approval. A single block is handled differently: Claude seeks a safer route to complete the task, or it stops and puts the question to the user. Both behaviors belong to the "Automatically approve" (Auto) permission mode.